# Design note: enabling scheduled tasks for an Enterprise organization

**Request.** An Enterprise organization has Chat and Cowork unified turned on. Its administrators would like members to use cloud scheduled tasks in claude.ai chat and Claude Cowork, while holding back the cloud scheduled tasks in Claude Code until those leave preview.

**Release status.** The two kinds differ. With Chat and Cowork unified turned on, an Enterprise plan gets cloud scheduled tasks in claude.ai chat and Claude Cowork as generally available features. The Claude Code kind is in research preview, with no exception for Enterprise, and its behavior, limits, and API surface may change.

**Available control.** Team and Enterprise plans have one scheduled tasks toggle, found at **Organization settings > Capabilities > Remote sessions**. It must be on for either kind of task to work.

**Finding.** The toggle can't deliver the requested split. An Owner has no way to use it to allow the generally available kind and block the preview kind.

**Toggle positions.**

1. *On.* The toggle's requirement is met for both kinds, the generally available tasks in chat and Cowork and the preview tasks in Claude Code.
2. *Off.* Scheduled tasks are disabled for all members. Members can't create new ones, and the tasks that already exist stop running.

**Consequence for rollout.** Switching the **Scheduled tasks** toggle off after members have adopted the feature does more than block new work. A nightly task that a team set up earlier stops as well. An Owner who turns the toggle off in order to avoid the preview feature also gives up the generally available tasks in claude.ai chat and Claude Cowork, since those depend on the same setting.